**Am I right that the Claude Cookbooks notebook review is supposed to separate must-fix problems from mere suggestions?**

Yes. The `notebook-review` command in Anthropic's anthropics/claude-cookbooks repository, which reviews Jupyter notebooks and Python scripts, tells Claude to provide a clear summary in three categories, each with its own marker:

- ✅ What looks good
- ⚠️ Suggestions for improvement
- ❌ Critical issues that must be fixed

Problems that have to be corrected go under ❌, while ideas for making the work better go under ⚠️. The ✅ category means the command also asks Claude to report what the notebook or script does well. These headings are written into the command file, `.claude/commands/notebook-review.md`.